**Q: Does the Foundation Models framework decide for itself when a prompt goes to Claude and when it stays on the device? I'd like to control that.**

You do control it. With Claude for Foundation Models (a Swift package, in beta), your app determines when to use Claude and when to use Apple's on-device model. The choice is made per session: pass the model you want to each `LanguageModelSession`. This session uses Claude:

```swift
import FoundationModels
import ClaudeForFoundationModels

let claude = ClaudeLanguageModel(
  name: .sonnet5,
  auth: .apiKey(ProcessInfo.processInfo.environment["ANTHROPIC_API_KEY"] ?? "")
)
let session = LanguageModelSession(model: claude)
```

Both models share the `LanguageModelSession` API, so switching between them means swapping the `model:` argument.